**Why does Claude Code ignore my mod's custom question dialog?**

I return my own tree for `AskUserQuestion`, the same way I replaced the spinner, and the stock dialog shows up anyway.

**Answer:** `AskUserQuestion`, the dialog Claude opens to ask the user a question, can't be replaced by a `ui.render` hook. A mod can only add to it. Return a tree that holds the reference from `next(e)`, which points to Claude Code's drawing, exactly once, with your elements above it:

```javascript
on('ui.render', { component: 'AskUserQuestion' }, async ($, e, next) => {
  const { Box, Text } = $.ui.resolve(e)
  const dialog = await next(e)
  return Box({ flexDirection: 'column', children: [Text({ children: ['Claude has a question'] }), dialog] })
})
```

With any other tree, Claude Code draws its own dialog.